INT-0917 is the interaction in `tickets.json` that decides the A-2201 case in the account-intelligence breakout of Anthropic's Agent SDK workshop. It is a February 4 email from Sarah Vance, the day-to-day owner at Pelledryn Data Sciences, and it reads: "David Oyelaran announced yesterday that he's leaving Pelledryn Data at the end of the month. He's been our exec sponsor for the platform since we brought it in." An agent that looks only at the account record never sees it.